**Fifty runs in one session, all from the same place**

A long-lived Claude Managed Agents session (beta) might finish one batch job after another until fifty workflow runs, each an execution of an agent-written program, have come and gone. That count is allowed, since a session's total number of runs has no cap. Every one of the fifty traces back to a single starter, because agents working inside a run's threads cannot launch further runs. That starter is the agent on the primary thread.